SDK toolsets for browser and computer use, in beta for Python and TypeScript, divide an agent's work between Anthropic's SDK and the developer. The SDK's share is running the loop and applying whatever checks the developer configured, for example an approval callback. The developer's share is the environment: a browser or a desktop, plus a driver, which is the code that operates it. A driver can come from a provider or be written by the developer.